**Which organization plugins come back turned on**

Whether an optional plugin from your organization is enabled again after a third-party configuration change depends on where it comes from. Plugins from the organization's plugins directory qualify, as do those from a marketplace at the gateway or bootstrap server's address. A plugin from any other marketplace, a git repository for example, needs Claude Desktop 2.42304.0 or later and an unchanged repository or URL. Claude Desktop on third-party (3P) restores these through its automatic copy of earlier third-party sessions, for plugins you had on before.